**`identifier` in an npm package entry**

In the `server.json` file used by the MCP Registry (in preview), `identifier` on an npm package entry holds the npm package name. It is separate from the top-level `name`, which is the Model Context Protocol (MCP) server's name. In this excerpt the package is `@username/email-integration-mcp` and the server is `io.github.username/email-integration-mcp`. The entry also carries `registryType`, `version` and `transport`.

```json
{
  "name": "io.github.username/email-integration-mcp",
  "packages": [
    {
      "registryType": "npm",
      "identifier": "@username/email-integration-mcp",
      "version": "1.0.0",
      "transport": { "type": "stdio" }
    }
  ]
}
```